**Scraping the agent's chatter for a kickoff notice**

A school district's planning bot posts to a staff channel when the agent begins redrawing bus routes. It detects the start by searching the agent's replies for phrases like "starting now," and it misses half of them.

Claude Managed Agents (beta) sends a structured signal. When an agent starts a workflow run, the execution of a multi-agent program it wrote, `workflow_run.created` arrives on the session's event stream. Track the run as open from then on. An abridged event:

```json
{
  "type": "workflow_run.created",
  "workflow_run_id": "wrun_01J8XkN5uT3vHpLqRfWdY2",
  "name": "Redraw bus routes",
  "description": null,
  "phases": []
}
```

`phases` lists the named stages the workflow declares, each with an `id`, a `name` and a `description`. The list is always present but can be empty. Any `description` is `null` when the workflow gives none. The bot can post `name` and show progress against `phases`.